A recipe-planning platform for restaurants has registered each restaurant with Anthropic. Its developer now adds the internal customer number, `cust-8f2a1c`, to outgoing Claude requests so that usage is tied to the right restaurant, and the Claude API answers with a `400`.

Attribution relies on user profiles, the records that let Anthropic separate each end customer's traffic. The value to send is the profile's own ID, which begins with `uprof_`, and not the platform's customer number. It goes in this header on every request made for that restaurant:

```text
anthropic-user-profile-id: uprof_011CZkZCu8hGbp5mYRQgUmz9
```

The Claude API rejects a malformed or unrecognized ID with a `400`, which explains the error. Omitting the header has a different result: the request simply isn't attributed to any end customer. The developer should look up the stored `uprof_` ID for each restaurant and send it consistently.